# Two views of one rollup rule: the proposal row and the mutation entry

In the TRES Finance plugin for Claude Code, the tres-rollup-rules skill handles each proposed rollup rule (a rule that merges repetitive sub-transactions into one entry per interval) in two forms. One is meant for the user and the other for the TRES Finance GraphQL API.

| | Proposal row (Step 3b) | Mutation entry (Step 5) |
|---|---|---|
| Format | A row of a numbered markdown table in chat | A camelCase object passed to `createSubTransactionRollupRules` |
| Purpose | Lets the user approve by number | Creates the approved rule |
| Contents | #, Rule Name, Wallet (id), Asset / Platform, Direction, Filter, Volume (sub-tx / tx), Interval, Validated Impact | Top-level `name`, `interval`, `createdBy`, plus a nested `rule` object |

The row comes with a priority hint based on sub-transaction count: LOW under 200, MEDIUM from 200 to 1000, and HIGH over 1000.

Inside the entry's `rule` object are fields such as the integer `internalAccountId`, `assetId`, `platform`, `balanceFactor`, `fees` and `methodIds`. Casing needs care here. As a mutation input the platform is an uppercase enum, `rule.platform: ETHEREUM`, and queries return it in uppercase too. Query filters take it in lowercase, as in `asset(platform: "ethereum")`.

An entry normally describes a new rule. TRES Finance also supports editing an existing PENDING rule through a top-level `ruleId: <id>`. Because a pending rule may be auto-approved after a delay, such an edit can collide with its activation, so the skill has Claude create new rules by preference and edit a pending rule only when the user explicitly asks for that.